`inference_geo` in the Claude API's legacy Messages usage report (`GET /v1/organizations/usage_report/messages`) names the inference geo used: `"global"`, `"us"` or `"not_available"`. It matches the request's own `inference_geo` parameter when that was set, and otherwise the workspace's `default_inference_geo`. A model that does not support specifying `inference_geo` is reported as `"not_available"`, and the `inference_geos[]` filter takes that same value for such models. The field is always `null` if the report is not grouped by inference geo.

```bash
curl -G https://api.anthropic.com/v1/organizations/usage_report/messages \
    -H 'anthropic-version: 2026-10-21' \
    -H "Authorization: Bearer $ANTHROPIC_API_KEY" \
    -d 'starting_at=2025-08-01T00:00:00Z' \
    -d 'group_by[]=inference_geo'
```